A corporate development manager is comparing a target's reported earnings with what the business normally makes, and she wants a list of items to examine. The datapack-builder skill, part of the investment-banking plugin in Anthropic's financial-services GitHub repository, lists six common adjustments to EBITDA (earnings before interest, taxes, depreciation and amortization):

1. Restructuring charges
2. Stock-based compensation
3. Acquisition-related costs
4. Legal settlements and litigation
5. Asset sales or impairments
6. Related party adjustments

These are not all automatic. Restructuring charges, for instance, are added back only if truly non-recurring, and a legal settlement only if it is a truly isolated incident. For every adjustment, the skill calls for a schedule that documents what changed and why, cites its origin, quantifies the dollar impact by year and assesses recurrence risk.